**Retrying a turn doesn't help after retirement**

Sending another message to an old session produces the same failure every time once its agent's model has been retired. Updating the agent doesn't rescue that session either, because an existing session can't change its model. The fix in Claude Managed Agents (beta) is a fresh session created with the updated agent. The failure to watch for in the event stream is a `session.error` event, and its type is `model_request_failed_error`.